**Annotated trace: one interrupt in Claude Managed Agents, moment by moment**

A Claude Managed Agents session (beta, header `managed-agents-2026-04-01`) is refactoring a parser when its user decides that the changelog matters more. The Python client sends two events in one call, with the interrupt listed first:

```python
client.beta.sessions.events.send(
    session.id,
    events=[
        {"type": "user.interrupt"},
        {
            "type": "user.message",
            "content": [
                {"type": "text", "text": "Leave the parser and draft the changelog."},
            ],
        },
    ],
)
```

`user.interrupt` stops the running agent, and the `user.message` behind it supplies the new direction.

**Moment 0: the call returns.** The events are queued at this point, and the call has not waited for the agent to stop. The session still reports `running`. The interrupt's `processed_at`, the timestamp set when an event finishes processing, is `None` in Python.

**Moment 1: the agent applies the interrupt.** A model response that is being generated stops immediately. When tool calls are running, the gap between moments 0 and 1 can be longer.

**Moment 2: the turn closes.** `user.interrupt` appears on the event stream, and a `session.status_idle` event ends the refactoring turn. That event's `stop_reason.type` is `end_turn`. A turn that the agent completed without interference carries exactly the same value, so this field cannot tell you that the parser work was cut short.

**Moment 3: the next turn opens.** The agent begins work on the changelog message that was queued after the interrupt.

One variation changes the trace. If the session has workflow runs open, a run that is running can hold the session in `running`, and the idle event of moment 2 might not arrive.